Adaptive thinking is the default on Claude Sonnet 5.5: the model judges how much to think, and the effort parameter steers that judgment. Its lowest setting is the `between_tools` type, which turns off up-front thinking:

```
thinking: {type: "between_tools"}
```

This setting is sent at `high` effort or below. The `"disabled"` type is not an alternative on Claude Sonnet 5.5, because it returns a 400 error.